Status checks are how Anthropic's server follows an MCP Task, a call that an MCP server runs past the usual MCP tool time limit in a Claude Managed Agents (beta) session with async tools. The checks continue until the task ends. Should the MCP server reject a check, or should checks keep failing, Anthropic's server closes the call with an error result. No cancel request accompanies that closure, which means the MCP server might still finish the work.